**Will `confirm` tell me that a click is about to hit a Send or Delete button?**

It won't. The `confirm` callback of the Anthropic TypeScript SDK's beta computer toolset (`computer_toolset_20260801`) is asked before each call runs, but it sees only the tool and its input, exposed as `ctx.member` and `ctx.input`. For a `left_click`, that means input such as `{ coordinate: [640, 360] }`, not what the click does on the screen.

So if the desktop has applications that can send, pay or delete, have a person approve clicks too. A callback that asks only about `type`, `key`, `hold_key` and calls carrying `text` returns `true` for plain clicks, and needs extending for such a desktop. With no `confirm` supplied at all, nothing is asked, clicks included.